InfiniteWatch MCP, a connector in the Claude marketplace for customer interaction data, is aimed at five kinds of teams: sales, customer support, QA, CX and operations. Its listing specifies that these teams are authorized ones. They use the connector by asking questions in natural language, and they do so without leaving Claude.